Kwame analyzes climate data and thinks in Python. He wants a small gauge of context usage at the bottom of Claude Code but finds shell syntax hard to maintain.

A Claude Code status line script can be written in Python: it receives JSON session data on stdin, and whatever it prints appears in the bar. `json.load(sys.stdin)` reads and parses the input in one step, and `data['model']['display_name']` gives the model name. The `or 0` covers a null `used_percentage`. String multiplication then builds a 10-character bar:

```python
#!/usr/bin/env python3
import json, sys

data = json.load(sys.stdin)
model = data['model']['display_name']
pct = int(data.get('context_window', {}).get('used_percentage', 0) or 0)

filled = pct * 10 // 100
bar = '▓' * filled + '░' * (10 - filled)

print(f"[{model}] {bar} {pct}%")
```

Kwame saves it as `~/.claude/statusline.py`, makes it executable and adds the path to his settings.